**Our support bot handles hundreds of chats a day. With the Claude Agent SDK we build the config at the top of each handler. Should the port to Claude Managed Agents create an agent in that same spot?**

No, move agent creation out of the handler. Constructing `ClaudeAgentOptions(...)` (TypeScript: `options`) for each run is the Claude Agent SDK pattern. In Claude Managed Agents, which is in beta, you call `client.beta.agents.create(...)` and `client.beta.environments.create(...)` a single time and reuse both results across sessions. The server persists the agent, so the handler only has to open a session that refers to the existing agent and environment. In Python:

```python
session = client.beta.sessions.create(
    agent={"type": "agent", "id": agent.id, "version": agent.version},
    environment_id=environment.id,
)
```

Here `agent` and `environment` are the objects that those two one-time calls returned.